The `event` query parameter turns a Console session URL for Claude Managed Agents into a deep link to a single event. Append it to the session URL and substitute the event's ID:

```
?event={event_id}
```

Such a link is handy in error reports, because it identifies the specific event involved. It leads into the Console session viewer, which is available to Developers and Admins only.